**Q: Python and TypeScript dev here. I want structured output from a Claude message thread, ideally with a different schema on each turn. Can the SDK helper do that?**

You can have structured output, but not a format that varies by turn. With the helper for message threads (the Claude API beta `message-threads-2026-08-12`, which keeps the conversation on the server), you give the output format when you create the helper, and a later turn can't change it. Decide on the shape of the result before the first request.

To get the parsed result in Python or TypeScript, call `thread.parse(...)` on the helper. The method name is the same in both languages. The C#, Go, Java, PHP and Ruby SDKs each return parsed output through a different mechanism.